**Q: Minimum integrations for running the On-Call Kit with Claude Tag?**

Three are required: your metrics source, your log store and your code host. The code host connection has to include the On-Call Kit's repo so that Claude can read its playbooks. The pager is optional. The Owner of your Claude organization attaches these connections to the access bundle, the service-account credentials that belong to Claude Tag (@Claude in your Slack channels). The kit's TAG-SETUP.md says to use read-only credentials everywhere to start, so that applies to the pager as well if you connect it.